# Code review: the support ticket routing demo

**Under review:** the Python driver loop for the routing example in the Claude Cookbook's "Basic workflows" notebook, published December 19, 2024. Here `tickets` is a list of three sample messages, `support_routes` maps four team names to specialist prompts, and `route()` is the notebook's function that picks a team and returns its reply.

```python
for i, ticket in enumerate(tickets, 1):
    print(f"\nTicket {i}:")
    print("-" * 40)
    print(ticket)
    print("\nResponse:")
    print("-" * 40)
    response = route(ticket, support_routes)
    print(response)
    print("+" * 80)
```

**Call count.** The single `route()` line stands for two LLM calls: one classifies the ticket and explains why, and another writes the answer using the selected specialist prompt. Three tickets therefore mean six calls. The notebook describes its workflows as trading cost or latency for potentially improved task performance.

**Coverage.** The recorded run exercised three of the four routes. The login problem landed on `account`, the unexpected card charge on `billing`, and the bulk data export question on `technical`. No ticket selected `product`, so the run shows no output from that prompt.

**Output structure.** The loop applies no formatting to `response`; the structure comes from each route's prompt. The `technical` prompt asks for a fixed opening line, exact steps, relevant system requirements, workarounds and an escalation path if needed. The reply to the export ticket matched it, opening with "Technical Support Response:" and moving through numbered steps, system requirements and workarounds for common problems before closing with an escalation path.

**Intended use.** The notebook labels this code a sample implementation that demonstrates the concept. It is not production code and should be read as an illustration of the pattern.